**Q: When did the MCP Registry working group get its charter?**

The initial charter of the MCP Registry Working Group was dated 2026-04-08. That charter defines the group's mission: to build and maintain the official MCP Registry, an open catalog and API for publicly available Model Context Protocol (MCP) servers, so that clients, sub-registries and end users can discover, evaluate and install them. April 8, 2026 is the first entry in the charter's changelog. A later entry, dated 2026-07-30, recorded a leadership change in which @tadasant stepped down as Lead while staying a WG Member and @rdimitrov became sole Lead.